Letting one health check catch a failure in another is the reason a Claude marketplace plugin tests the GitHub command-line tool `gh` along two paths each day. On one side, a scheduled task in Cowork reaches the Mac host's `gh` via Desktop Commander. On the other, a cloud Routine in Claude Code calls `gh` natively. The listing says that this duplication is deliberate and works in both directions. The plugin built this way is GitHub CLI Health Check.